**How to Reconcile a Business That Takes Square and Stripe Payments**

The month-end-prep skill ships in Anthropic's Small Business plugin (repository anthropics/knowledge-work-plugins on GitHub). Its Payment Processor Settlements Reference covers three processors, PayPal, Square and Stripe, and gives the logic for matching their deposits to bank deposits in QuickBooks. These steps apply it to a business with more than one processor.

1. **Collect the Square payouts.** Square's name for a settlement is a Payout, and one payout spans 1–2 business days of sales. From the Square Payouts API, read `id`, `arrived_at`, `amount_money.amount` and `status`.
2. **Filter and interpret them.** Keep only payouts whose `status` is `PAID`. Treat `amount_money.amount` as the net payout in cents, and treat `arrived_at` as the date the money landed in the bank account.
3. **Allow for Square's timing.** Funds normally arrive on the next business day. With Square Instant Transfer they may arrive on the transaction date itself.
4. **Review the Stripe payouts.** When the user operates a platform on Stripe Connect, individual transfer payouts may look unusual. Claude is told to have the user confirm their Stripe account type whenever payout patterns differ from what is expected.
5. **Run the matching once per processor.** Each processor gets an independent pass against the QuickBooks deposits.
6. **Aggregate the flags at the end.** A QuickBooks deposit is not flagged until all connected processors have been checked. The reference's example is a deposit that fails to match PayPal but is legitimately a Square payout.